No restart is needed after changing a rule, because edits to a rule's `.local.md` file take effect immediately. Someone who sets `enabled: false` in a rule's frontmatter, for example, has nothing further to do. Users see this reminder as the last line of the footer printed by `/hookify:list`, the command that shows configured rules in the hookify plugin from Anthropic's claude-plugins-official GitHub repository.